Claude Sonnet 5.5 is the last resort for Messages API code that needs faster responses than Claude Sonnet 5.6 delivers. It can run with thinking off, using the type `"between_tools"` where other models used `"disabled"`. Two measures on Claude Sonnet 5.6 come ahead of it. Set effort to `low` first. If that falls short, prompt the model to think less, accepting that quality can drop, particularly on tasks that call for reasoning. Switch to or remain on Claude Sonnet 5.5 only when both prove too slow.